In a proposal for a real-estate brokerage, a contractor wants to promise that her listing-description generator "will always process" a fixed number of Claude API requests per minute, quoting her tier's published figure as the floor.

That wording misreads the figure. The spend limits and rate limits described for the Claude API represent maximum allowed usage. They are not guaranteed minimums. A tier's number marks how far the organization is permitted to go, and it is no promise that this much throughput is always available. The limits are intended to reduce unintentional overspend and to ensure that resources are distributed fairly among users.

The proposal can cite the tier's limit as an upper bound on what the generator may send. It should not present the limit as assured capacity, and the design should tolerate running below it.